Which shell commands and operators are acceptable is a choice every Claude API bash tool application makes for itself. No sample settles it. A workflow that writes files with `>`, pipes output with `|` or chains steps with `&&` would be blocked by Anthropic's example Python check whenever those operators stand as separate words. Remove the spaces so an operator is glued to a word, and the same check misses it. For enforcement, depend on a container or virtual machine around the session, and treat that example function, `validate_command`, as a tripwire for obvious mistakes.